**My script searches Admin API results for the "Limited Developer" role and finds nothing. What's the identifier, and what does the role restrict?**

The Admin API names the Workspace Limited Developer role differently from the Claude Console:

```
workspace_restricted_developer
```

Its restrictions cover two areas of the Console. On the Files page, the member can't download or delete files. For Claude Managed Agents, the member can't open or start sessions, open memory stores, or manage deployments. All of these limits are specific to the Console's interface. They don't carry over to the API, where the role has the same access as Workspace Developer, so they shouldn't be treated as a security control.